`UpdateSession` is the AWS IAM action that Claude Platform on AWS checks for `POST /v1/sessions/{id}`, the route that modifies an existing Claude Managed Agents session. It does not start sessions: `POST /v1/sessions` is governed by `CreateSession`. It also leaves out two end-of-life operations, since `POST /v1/sessions/{id}/archive` maps to `ArchiveSession` and `DELETE /v1/sessions/{id}` maps to `DeleteSession`. All four actions carry the IAM service prefix `aws-external-anthropic`, as in `aws-external-anthropic:UpdateSession`.